Session archiving has two effects that matter after self-hosted Claude Managed Agents on Kubernetes moves from `runc`, the standard container runtime, to gVisor or Kata. It ends the earlier sessions, which otherwise keep running under `runc`, since the move does not carry them over. It also deletes each archived session's `/workspace` volume. Copy out any files that you need before archiving.